A `MessageCreateParams` object stored in `parameters` is the request for a streamed call in the Claude API C# SDK. This one asks `claude-opus-5-6` for a haiku with `MaxTokens` set to 64000 and a single `UserMessageParam`:

```csharp
using Anthropic;
using Anthropic.Helpers;
using Anthropic.Models.Messages;

var parameters = new MessageCreateParams
{
    Model = "claude-opus-5-6",
    MaxTokens = 64000,
    Messages = [new UserMessageParam { Content = "Write a haiku" }]
};
```

The object is then passed to `client.Messages.CreateStreaming(parameters)`, whose stream sends a new request on each pass.